**Finding which connection failed in a Claude Tag thread**

To learn which connection caused a failure in Claude Tag, look for a name in parentheses, such as `("gateway.example.com")`, in the text Claude quotes. It can appear when the status is HTTP 403 or 502, though not always: a channel where Claude has channel-only access is one case without it. The two reasons that come with 503 leave it out. This one-line reason, paired with an HTTP status, is how a request fails when it can't be sent with a federated credential from Federated agent access.